`getAccessToken()` is the function that obtains a Zoom access token in the webhook example of the Zoom plugin for Claude (anthropics/knowledge-work-plugins). It joins the client ID and client secret with a colon, base64-encodes the result, and sends it in an `Authorization: Basic` header. The request is a POST with a null body to Zoom's token URL, carrying `grant_type=account_credentials` and the account ID. The function returns `response.data.access_token`.

```javascript
async function getAccessToken() {
  const credentials = Buffer.from(
    `${process.env.ZOOM_CLIENT_ID}:${process.env.ZOOM_CLIENT_SECRET}`
  ).toString('base64');

  const response = await axios.post(
    `https://zoom.us/oauth/token?grant_type=account_credentials&account_id=${process.env.ZOOM_ACCOUNT_ID}`,
    null,
    { headers: { 'Authorization': `Basic ${credentials}` } }
  );

  return response.data.access_token;
}
```